**My bulk import with the `ant` CLI started failing partway through, yet updates to the same store go through fine. What's going on?**

Check how many memories the store holds. A Claude Managed Agents memory store (beta) is limited to 10,000 memories, and that pattern matches a full one. At the limit, anything that would add a memory fails: `ant beta:memory-stores:memories create`, the underlying `POST /v1/memory_stores/{memory_store_id}/memories` request, and the agent's own file writes to unmapped paths. Memories already in the store stay readable and editable, which is why updates succeed.

To recover, delete stale or redundant memories. You can also attach a fresh store for new content, since each store has its own limit, and keep the original attached with `read_only` access.